**What a Python context usage report always contains**

A per-category token breakdown comes with every `get_context_usage()` result in the Python Agent SDK. Entries under `categories` have `name`, `tokens` and `color`, while `isDeferred` is optional, and their type is `ContextUsageCategory`. Also guaranteed are `totalTokens`, `maxTokens`, `rawMaxTokens`, `percentage`, `model`, `isAutoCompactEnabled`, `memoryFiles`, `mcpTools`, `agents` and `gridRows`. These make up the required keys of `ContextUsageResponse`.

```python
# usage is the result of ClaudeSDKClient.get_context_usage()
print(usage["model"], usage["percentage"], usage["isAutoCompactEnabled"])
for c in usage["categories"]:
    print(c["name"], c["tokens"], c.get("isDeferred"))
```